An admin on a Team or Enterprise plan who wants to limit the sites Claude can visit doesn't maintain separate rules for each browser. One pair of lists covers the browser built into Claude Desktop, the browser in Claude Code, and the Claude in Chrome extension. These are the organization's site allowlist and site blocklist. Where the organization handles sensitive data, Anthropic advises a restrictive allowlist.